USD 176,100 is the Social Security cap stated for a 2025 scenario in which a fictional sole proprietor does not reach it, so the whole 15.3% self-employment tax rate applies. The rate is charged on the SE base, which is 92.35% of annualized net profit, making the formula annualized net profit × 92.35% × 15.3%. For USD 142,000 that works out to USD 20,064. The calculation comes from the quarterly estimate example in the tax-season-organizer skill of Anthropic's Small Business plugin.